`BashSession`, Anthropic's minimal Python class for keeping a bash process alive for the Claude API bash tool, does not include a timeout. Its `execute_command` method reads output until a sentinel, the marker line printed after each command, shows up, and it sets no deadline. A complete implementation adds one. When a command hangs, the timeout kills the shell along with every process it started, and then it restarts the session.